**The Extensions Track SEP as the gate to Beta and Stable**

An Extensions Track SEP is the reviewed proposal that a Model Context Protocol (MCP) extension needs in order to advance. Under SEP-3392 (Extension Lifecycle, created 2026-09-25), entry to Beta requires one, including its Security Implications section. Entry to Stable requires a second full SEP review. Extensions that SEP-3392 classified when it reached Final, such as `ext-tasks` and `ext-apps`, need no new SEP, because their existing SEPs count for the stage assigned.